SEP-2577 (created 2026-04-14) rests on the aim that the Model Context Protocol (MCP) specification stays minimal and focused. It treats a feature as a candidate for removal when the feature sees low adoption, overlaps with existing alternatives, or imposes an implementation burden out of proportion to its value. Keeping such features in the core adds work for every client and server, slows the protocol's evolution and makes the specification harder to learn. The proposal finds that Roots, Sampling and Logging meet these criteria.